**One configuration, thousands of clean starts**

A subtitle-cleanup service processes each uploaded film as a separate agent job. Its developer wrote a script that redefines the whole workspace before every job, fearing that temp files from one film would turn up in the next.

Claude Managed Agents (in beta, header `managed-agents-2026-04-01`) makes that script unnecessary. An environment is the definition of the sandbox where an agent runs. The developer creates it a single time, saves its ID, and supplies that ID whenever a session starts. Many sessions can point at the same environment, yet they do not share a sandbox: every session receives an isolated one, a fresh Linux container. In the Python SDK, each film needs only this call, where `agent` and `environment` already exist:

```python
session = client.beta.sessions.create(
    agent=agent.id,
    environment_id=environment.id,
)
```